A freelance developer named Tomasz is about to try a code-security plugin over the weekend and wonders what he needs before it will work. For Opsera DevSecOps, listed in the Claude plugin marketplace, the answer is an Opsera account. The plugin does not stand alone: it connects to Opsera's cloud platform via MCP, the Model Context Protocol that links an assistant to outside tools and services. Its listing states that the account is required and that a free trial is available. Tomasz can therefore start on the trial, install the plugin, and then use its architecture, security, compliance and SQL analysis tools through that connection to Opsera's platform.